**`gen_ai.conversation.id` on `anthropic.messages.tool_runner`**

On the `anthropic.messages.tool_runner` OpenTelemetry span from the Anthropic SDK, `gen_ai.conversation.id` holds the conversation ID that the application passed with the `conversation_id` option. The option's spelling depends on the language:

- TypeScript, Java, and PHP use `conversationId`.
- C# uses `ConversationId`.
- Go uses `option.WithOpenTelemetryConversationID()`.

When the application doesn't pass the option, the attribute is absent from the span.